**Q: I have the ID of a file someone attached in a Claude chat. Can I check what it is through the Compliance API without pulling down the whole thing?**

Yes. The Claude Compliance API has a "Get file metadata" endpoint for this:

```
GET /v1/compliance/apps/chats/files/{claude_file_id}
```

It retrieves metadata for a file that is referenced in chat messages and does not download the file content. The response covers details such as the display name, MIME type, size and the chats the file is attached to. When you do want the actual bytes, call the sibling `/content` endpoint instead. Metadata and content are separate requests, so you can inspect a file first and decide afterward whether to download it.